**Q: Does Anthropic have a product for building autonomous agents, and how finished is it?**

It does, and the name to look for is Claude Managed Agents. You define an agent (a model plus its system prompt, tools, MCP servers and skills), run it as a session inside a sandbox, and stream its responses back to your application.

On maturity: Claude Managed Agents is in beta. The beta header that identifies the feature has this value:

```text
managed-agents-2026-04-01
```

The beta status also shows in the Python SDK, where agents are created through the `beta` namespace with `client.beta.agents.create(...)`.